A bicycle repair shop owner named Tomasz wants to start paid advertising but has no idea what kind of ad works in his trade. He would like to see what is succeeding for others first, then set up his own campaigns and check the results against his site traffic.

The Hermoso plugin in the Claude marketplace addresses each step, according to its listing. It says a user can "research the ads already working in any market," which covers Tomasz's first question. It also says a user can build and manage their own Meta, Google Ads and TikTok campaigns, and report on their own ad accounts and website analytics, all from Claude.

The scope differs between these tasks. The research reaches any market, while the reporting and campaign management described in the Hermoso listing apply to the user's own accounts, analytics and campaigns.